**Claude Tag account-state prompt**

The account-state prompt in Claude Tag asks for the current state of one named account, meaning a customer record. A user posts it in the account or deal channel in Slack:

```text
@Claude what's the state of the Acme renewal? Last activity, open items, and who owns the next step.
```

Claude's reply lists last activity, open items, and who owns the next step for that account. The channel must have a Go-to-market connection such as Salesforce, HubSpot or Gong.